Reviewing a junior colleague's pre-call equipment check, Hannah notices that the camera test runs before the browser has asked the visitor for access. She wants an agreed sequence to cite in her review.

The Probe SDK runbook in the partner-built Zoom plugin, in Anthropic's knowledge-work-plugins repository, tells developers to confirm the lifecycle order of the Zoom Probe SDK, Zoom's web diagnostics kit. It lists five steps:

1. `requestMediaDevicePermission()`
2. `requestMediaDevices()`
3. `diagnoseAudio(...)` / `diagnoseVideo(...)`
4. `startToDiagnose(jsUrl, wasmUrl, config, statsListener)`
5. `stopToDiagnose*` and `cleanup()` on exit

Permission comes first, then the device request, then the audio and video tests, then `startToDiagnose`, and finally stopping and cleanup. Her colleague's code calls step three ahead of step one, so Hannah asks for the calls to be reordered to match.